# Timeline of an srt-proxy session

`srt-proxy`, the standalone proxy of Anthropic Sandbox Runtime, has no policy of its own and consults a separate decider process. This timeline follows version 1 of their protocol with `--parent-proxy` set, so allowed traffic passes through a second proxy, the parent.

**1. The proxy greets.** Its opening message is exactly:

```json
{ "t": "hello", "proto": 1 }
```

**2. The decider replies.** Its hello repeats the version and adds the egress lists `allowedDomains` and `deniedDomains`, and nothing more. An entry is a lower-case DNS name, a `*.` wildcard of two labels or more, or an IP literal, optionally with `:port`.

**3. A CONNECT arrives.** A host outside the lists, or on the denied list, gets 403, and the decider is not asked.

**4. The proxy sends a `req`.** The first id is 1, and ids strictly increase. `host` and `port` name the CONNECT target in canonical form, lower-case with no trailing dot (on the plain path they come from the absolute URI). `hostHeader` appears when the client sent one, and `headers` lists the values of each lower-case name in order, leaving `Host` apart. The verdict's `action` is `allow`, `deny` or `need_body`.

**5a. On a deny,** the client receives the verdict's `status`, between 400 and 599, plus the `reason` if one was given. Nothing is dialled.

**5b. On an allow,** the header edits and credential are applied first, and the request then enters a CONNECT tunnel through the parent. It cannot go direct: there is no fallback if the parent is down, `NO_PROXY` has no effect, and plain HTTP is refused.

**6. The upstream leg can still fail.** If the parent refuses, its status line is quoted in both the status line and the body of the response. A host that spends over 30 seconds on the TLS handshake in an open tunnel earns the request a 502.